**Is the Discord the only way to get help with Claude? My company blocks it.**

No, it's one of two channels. If you have questions about Claude, you can contact Anthropic's support team at https://support.claude.com/, or you can ask in the Discord community at https://www.anthropic.com/discord. With Discord blocked on your work network, the support team is the route to use.

These channels serve developers integrating Claude into an application as well as people who use Claude directly. Some questions also have a dedicated page that may answer them sooner: pricing is at platform.claude.com/docs/en/about-claude/pricing, and model lifecycle status is at platform.claude.com/docs/en/about-claude/model-deprecations.